Client capabilities travel in `_meta` under Model Context Protocol (MCP) revision `2026-07-28`, so that is also where a client announces an optional extension it supports. The following metadata nests an `extensions` map within `io.modelcontextprotocol/clientCapabilities` and gives one extension a `mimeTypes` setting:

```json
{"_meta": {"io.modelcontextprotocol/clientCapabilities": {"extensions": {"io.modelcontextprotocol/ui": {"mimeTypes": ["text/html;profile=mcp-app"]}}}}}
```

The identifier used here, `io.modelcontextprotocol/ui`, stands for the MCP Apps extension.